# Cost review: why `usage` exceeded our browser agent estimate

**Context.** Our agent calls Claude Opus 5.5 through the Messages API. It uses the browser use tool, a client toolset of member tools such as `navigate` and `read_page` that our executor runs in our own browser. We declare it with one entry in `tools`:

```json
{"type": "browser_toolset_20260801"}
```

**What we budgeted.** We planned for about 6,610 input tokens per request. That is the overhead of the default members on every supported model except Claude Sonnet 5, where it is about 6,670. It pays for the member tool definitions and the tool use system prompt, and nothing else.

**Gap one: optional members.** A teammate later enabled all four optional members, which adds about 880 tokens. The definition overhead became roughly 7,490.

**Gap two: a second tool.** The request also declares the bash tool. The browser figure excludes it, just as it excludes the computer use tool, the text editor tool and custom tools. Each carries token costs of its own.

**Gap three: results.** Browser use follows standard tool use pricing, so what the executor returns counts too. Screenshots and `zoom` images are billed as image input. Accessibility trees, page text, and console or network entries consume tokens as text results.

**Actions.**

1. Disable members we never need through `configs` on the toolset entry, which reduces the overhead.
2. Run each changed tool list through the token counting endpoint for an estimate before release.
3. Record the response's `usage`, which reports the exact count for a request.